Jonas points Claude Code at his company's LLM gateway with `ANTHROPIC_BASE_URL` and keeps hitting `400` errors about `adaptive` reasoning. A teammate suggests declaring what the model supports with `ANTHROPIC_DEFAULT_OPUS_MODEL_SUPPORTED_CAPABILITIES`, which helped her with a pinned model ID on Google Cloud's Agent Platform.

It won't help Jonas. Claude Code's model configuration capability variables apply only to provider configurations, such as `CLAUDE_CODE_USE_BEDROCK` and `CLAUDE_CODE_USE_VERTEX`, and not behind an `ANTHROPIC_BASE_URL` gateway. His teammate's setup used `CLAUDE_CODE_USE_VERTEX`. For his error, the fix is an upgrade of the gateway's upstream, or `CLAUDE_CODE_DISABLE_ADAPTIVE_THINKING=1` if he runs Claude Opus 4.6 or Claude Sonnet 4.6.